**We're moving our Claude Messages API calls to Amazon Bedrock. I can keep `"model": "claude-opus-5-5"` and just swap the host, right?**

The model ID changes as well. On Amazon Bedrock it takes an `anthropic.` prefix, so `claude-opus-5-5` becomes `anthropic.claude-opus-5-5`. The endpoint is `https://bedrock-mantle.$AWS_REGION.api.aws/anthropic/v1/messages`, where `$AWS_REGION` is your AWS region. Note that the path also gains an `/anthropic` segment compared with `https://api.anthropic.com/v1/messages`.

```json
{
  "max_tokens": 1024,
  "messages": [{"content": "Hello, world", "role": "user"}],
  "model": "anthropic.claude-opus-5-5",
  "stream": false
}
```

In the beta API reference example, the rest of the body is identical on both platforms, including `system`, `thinking` and `tools`. Authentication differs, since the Bedrock call is signed with AWS SigV4 instead of using an Anthropic API key.